A museum's exhibit-script tool has a homemade step that asks the old model to summarize its reasoning whenever a curator's thread changes models. The developer wonders whether the step is still needed for a move to Claude Mythos 5.2.

Preserved thinking covers it: `thinking` blocks replayed in `messages` are used when the new model reads blocks from the model that wrote them. Claude Mythos 5.2 and Claude Fable 5.2 read each other's blocks, plus those from:

- Claude Fable 5.1, Claude Mythos 5.1, Claude Fable 5 and Claude Mythos 5
- Claude Opus 5.5, Claude Sonnet 5.5 and Claude Haiku 5.5
- Claude Opus 5 and earlier Opus, Sonnet and Haiku models

The developer changes the `model` field and resends the history unedited. This works on every platform that offers both models, though account-bound blocks still work only in the producing account or a linked one.